Owning the organization doesn't get a refused Claude Tag change through. If claude.ai or Slack turns down a manual change, such as disconnecting a workspace in claude.ai, an organization owner meets the same refusal as anyone else. These refusals come from the read-only mode rules, which govern manual changes while Claude Tag read-only mode is on. They belong to the Claude Tag API, a beta for Claude Enterprise organizations only, whose beta header is `experimental-claude-tag-2026-10-21`.